**Can I just log `event.error.message` when a Claude Managed Agents session fails, or do I need a null check?**

Add the check. A Claude Managed Agents session (beta) reports its errors as `session.error` events on the event stream, and the documented Python SDK handler doesn't assume that `event.error` is present. It falls back to the string `"unknown"` when the field is missing, prints the message, and stops reading the stream:

```python
with client.beta.sessions.events.stream(session.id) as stream:
    for event in stream:
        match event.type:
            case "session.status_idle":
                break
            case "session.error":
                error_message = event.error.message if event.error else "unknown"
                print(f"\n[Error: {error_message}]")
                break
```

The conditional expression reads `.message` only when `event.error` is set, and the `break` ends the loop once the error has been printed.